**Adding a subagent without losing the ones already listed**

Sending only the new agent drops the others, because a `predefined_agents` list in an update replaces what was stored; send the full list. Claude Managed Agents (beta) leaves alone whatever you omit, resets anything sent as `null` to its default along with its contents, and replaces a setting whose `type` differs, defaulting that setting's omitted fields. Include `type` on every object and `model` on an enabled `advisor`. These rules hold for updates that keep the `multiagent_20261001` type, which Amazon Bedrock doesn't offer.

```json
{
  "multiagent": {
    "type": "multiagent_20261001",
    "subagents": {
      "type": "enabled",
      "predefined_agents": [
        { "type": "agent", "id": "agent_01J8XkN5uT3vHpLqRfWdY2" },
        { "type": "agent", "id": "agent_01HqR2k7vXbZ9mNpL3wYcT" }
      ]
    }
  }
}
```